**Q: Our legal team keeps its documents in GC AI, and I spend most of my day in Claude. Is there a way to work with those files without switching back and forth?**

Yes. GC AI is listed as a plugin in the Claude marketplace, at claude.com/marketplace/plugins/gc-ai. It lets you work in your GC AI legal knowledge base from Claude. According to the listing, you can upload documents, run review playbooks, and ask questions grounded in your own files. The listing describes all of these actions as happening "as you," meaning the plugin acts as the user in GC AI. The listing page has an "Add to Claude" button.